An auction house runs several catalog-writing jobs overnight as scheduled deployments on Claude Managed Agents. Its log pairs each "started" webhook with the next "finished" webhook to arrive, and the pairs are often wrong, since events are not delivered in the order they occurred.

The reliable key is `data.deployment_run_id`. A run's `deployment_run.started` event and its `deployment_run.succeeded` or `deployment_run.failed` event carry the same value. In a Python SDK handler (`record_run` is the app's own function):

```python
event = client.beta.webhooks.unwrap(
    request.get_data(as_text=True),
    headers=dict(request.headers),
)
data = event.data
if data.type.startswith("deployment_run."):
    record_run(data.deployment_run_id, data.type)
```

Payloads hold only the event type and resource IDs, so the details need a second step. Fetch the deployment run: after a success it gives the `session_id`, and after a failure it gives `error.type` and `error.message`. Manual runs emit none of these events.